A success rate of 3.8% against Claude Opus 5, compared with 17.6% against Claude Opus 4.5, is what Anthropic reported on August 26, 2026 for prompt injection attacks that reached the model with no additional safeguards in place. Running Opus 4.5 with probes that screen web content, under the strongest safeguards available in November 2025, gave 16.7%. The figures come from the newer Claude in Chrome evaluation, whose stronger attacks were sourced by professional red-teamers.